Elena, an event planner, sent out several client agreements for electronic signature and has lost track of which ones have come back.

If DocuSign is connected, the business-pulse skill in Anthropic's Small Business plugin includes a Signatures section for unsigned envelopes, DocuSign's term for what gets sent out to be signed. Claude calls `getEnvelopes` filtered to sent status and flags, by name, any envelope that has sat unsigned for more than 3 days. An agreement Elena sent five days ago with no signature would be named in her report, while one sent yesterday would not yet be flagged. When DocuSign is not connected, the skill omits the Signatures section entirely.